**Giving a group the Claude Code settings it had before group configurations**

An Enterprise group that now has its own Claude Code configuration may need the settings from when it still received the single configuration shared across the organization. Those settings come over by copying them into the group's configuration. If the current shared settings are too recent, an older version can be chosen first from a version menu. Be careful with the **Restore this version** button there, since it alters the shared configuration. The place to find these settings is the organization-wide configuration page for Claude Code managed settings on claude.ai.